**We've got video working in our Zoom Video SDK web app and now I'm moving on to sound. What can I listen for on that side, for things like highlighting whoever is talking?**

The reference table in the partner-built Zoom plugin's event-handling guide for the Zoom Video SDK for Web lists four Audio events. For highlighting the talker, use `active-speaker`, which fires when the active speaker changes. `current-audio-change` fires when the local audio state changes. `host-ask-unmute-audio` fires when the host requests an unmute. `auto-play-audio-failed` fires when the browser has blocked autoplay.

```javascript
client.on('active-speaker', (payload) => {
  if (payload.length > 0) {
    console.log('Active speaker:', payload[0].userId);
  }
});
```